"We fail closed, so an old server will just reject uploads until I update it," reasons a developer at a drone photography business. That assumption is wrong for Inference hooks, the Claude Enterprise feature that sends checks to an organization's AI security server.

**Failure handling** decides what occurs when the server is unreachable or a verdict times out. A server with no rules for file frames, the messages sent for uploads, normally doesn't fail at all. The protocol instructs it to allow any frame type it doesn't recognize, so it answers `allow`, and every file passes whether **Mode** is **Block the request** or **Allow the request**.

The safe sequence puts the server first. The developer adds rules for the file frame and deploys them, and only afterwards turns on **Check files**, which is in beta, and confirms.